An expense-tracking app feeds receipt text to Claude and stores the merchant, date and total in a database. The prompt pleads for "JSON only," and behind it sits a growing pile of regular expressions that strip stray sentences and repair renamed keys.

Structured outputs, a Claude Platform feature, is the replacement for that cleanup layer. The developer gives a JSON schema, which is a formal description of the fields and types that a JSON document should have, and the feature makes Claude's response follow it. For the expense app, the schema would describe the merchant, the date and the total.

The shape of the answer then comes from the schema that the developer supplied, and no longer depends on wording in the prompt. The app's code can read the response against the same schema that it handed to Claude.